**A reply on my message thread came back with `stop_reason` set to "refusal". I assumed I'd just continue from its id with a reworded question. Fine?**

Don't continue that thread. When you manage message threads yourself on the Claude Messages API (beta `message-threads-2026-08-12`), handle a refusal before you record anything. Clear the stored previous message id and keep the turn out of your history. In Python, inside your send function:

```python
if reply.stop_reason == "refusal":
    previous_id = None
    return reply
```

With no `previous_id`, the next turn goes out as a create request built from your own history. On that turn, omit the refused messages or rephrase them. One thing can't simply be dropped: if your history ends with a pending `tool_use`, it still needs a `tool_result`.